One skill per operational domain is the organizing principle for the seller side of Anthropic's commerce blueprint. Pricing and promotions map to pricing-promotions, inventory to inventory-operations, and campaigns to marketing-campaigns, with catalog-listings and performance-insights completing the set of five. Together these are the skills of the merchant agent in the anthropics/commerce-agents reference implementation.